**Q: Our company runs its own GitLab instance, and we don't use GitLab.com. Does that rule out the GitLab plugin for Claude Code?**

It doesn't. The GitLab plugin in the Claude plugin marketplace works with both GitLab.com and self-managed GitLab instances. A team whose projects live on GitLab.com and a team that operates its own GitLab installation can both use it to connect Claude Code to their instance. You install the plugin and authenticate with your GitLab account before working with your projects from Claude Code.